A developer adapting open lesson-planning files for a tutoring organization needs to know what happens when the database of academic standards isn't hooked up. The `k12-lesson-plan-creation` skill in anthropics/k12-teacher-skills handles both cases for social studies, following "Step 2 — Ground in standards" in its SKILL.md.

The connection in question is the Learning Commons Knowledge Graph, a Claude connector that provides access to academic standards across all 50 states. If it is connected, Claude is to use the Social Studies section of `references/learning-commons-kg.md`. If it is not connected, Claude is to proceed from best knowledge and add the disclaimer footer. One limit holds for social studies lessons generally: Claude is told never to fall back to the C3 Framework, an inquiry design framework, when a state standard is unavailable.